**How can I tell whether a GoHighLevel automation is working, meaning how many people went through it and where it breaks?**

The Workflow Builder for GoHighLevel plugin, listed in the Claude marketplace, has a skill for this called check-automation-results. Its listing says the skill shows how a GoHighLevel workflow performs: how many people entered, how many finished, how many replied and how many left. It also shows which steps fail and why. The skill's description names a question about how many people a workflow reached as one occasion to use it. For a single person who missed a message or got stuck, the plugin has a separate skill, trace-contact.